The bounded push-only flush is what the Python SDK gives a session that dies mid-run in the docker-memory self-hosted sandbox demo of anthropics/claude-quickstarts. It acts on the memory directory, the container's local copy of the session's memory store. The flush only pushes local changes toward the server, and it is bounded. It stands in for the final reconcile, which belongs to sessions that reach a clean end.